**Q: Does adding `allowed-tools` to a skill's frontmatter change how the Claude Enterprise Plugins API classifies my plugin?**

It can. The Plugin object's `reach` field (`remote`, `privileged`, `contained` or `null`) classifies how far the served version reaches. A version that is not `remote` becomes `privileged` when a skill, command or other Markdown file pre-approves tools through `allowed-tools` in its frontmatter.

Two kinds of value are exempt: an empty one, and one that names only `AskUserQuestion`, `TodoWrite` and `ToolSearch`. Any other value triggers `privileged`, so adding one more tool beside those three is enough. The rule isn't limited to skills and commands, so check the frontmatter of your other Markdown files too. An exempt value doesn't guarantee `contained`, since a hook or settings would still make the version `privileged`.